An accounting-software vendor has standardized on Claude Opus 4.7 and wants it to test the product's desktop installer by clicking through each screen. The developer is drafting the first request and wonders whether anything beyond a tool entry is needed.

It is. The computer use tool, which gives Claude screenshot, mouse and keyboard control, is in beta on this model, and beta features are reached with a beta header. For Claude Opus 4.7, Claude Opus 4.6, Claude Sonnet 4.6 and Claude Opus 4.5, the required value is `computer-use-2025-11-24`, sent on every request. These four models support computer use only through the `computer_20251124` tool version.

With an Anthropic SDK, the developer uses the beta namespace and passes the value through `betas` (`Betas` in C# and Go, `.addBeta()` in Java, `.add_beta()` in Rust).